**Questions a product owner might ask about the AI-native SDLC playbook**

Anthropic's AI-native SDLC playbook (Louis Claxton, August 21, 2026) gives the product owner a central role in its Plan and Design stages. Two files matter here: `intent.md`, a proto-spec in the originator's own terms, and `spec.md`, the requirements and design spec.

*Must another play be adopted before capturing intent?*
No. The `intent.md` play lists no prerequisites. Its infrastructure consists of Claude access for people who are not engineers (claude.ai or Cowork), an agreed template, and a shared, version-controlled home for intent that the product owner watches.

*Are requirements and design still separate phases?*
In the playbook's Stage 2 they collapse into a single prompted session. Claude works from the accepted `intent.md` and produces the spec under the constraints of the organization's brand, security, compliance and UX skills, flagging areas of concern. The playbook says the traditional split between analysts and designers exists for accountability but is slow and lossy.

*What does reviewing the spec involve?*
The product owner compares it with the idea, asking whether it solves the stated problem and whether the open questions from `intent.md` are answered or carried forward. Flagged concerns come first, because they are the points an analyst would have escalated. Each is resolved with its policy owner before engineering sees the spec.

*Why commit both files together?*
With `spec.md` alongside `intent.md`, the pair records what was asked for and what was decided.

*How does this work for user interfaces?*
Front-end work is the playbook's clearest example. With an accepted `intent.md`, the product owner builds a mock from it in Claude Design (beta) and iterates. The mock is then exported to Claude Code to build.